Your Anthropic account team is the contact for moving a user profile link from one organization to another. Such a link ties an AWS account on Amazon Bedrock, or a Google Cloud project on Claude Models on Google Cloud (Google managed), to the organization that creates the user profiles representing your end customers. Relinking in the Verification Portal doesn't work for a move, since the portal refuses an account or project that another organization already has linked.